**I'm going to cancel my Claude Pro subscription for a while. I assume my leftover usage credits either come back to my card or let me keep chatting without the plan?**

Neither happens. Canceling a paid Claude subscription (Pro, Max or Ultra) doesn't refund your usage credits, the purchased balance that covers usage beyond your plan's included limits. The balance remains on your account after you cancel, but you can spend it only with an active paid plan. Expiration is also worth checking: credits purchased on or after December 7, 2026 generally expire 12 months after purchase, and your dates are listed on the Usage page in Settings.